Claude Code and the plugin's page in claude.ai are the two places that hold usage figures for a Claude plugin that a builder distributes themselves or inside their organization. A plugin is a package that can bundle an MCP connector, skills, an MCP App, commands and agents. Claude Code is Anthropic's command-line coding tool. The developer portal serves a different case, namely plugins and connectors listed in Anthropic's directory.